A developer at a game studio builds Claude requests whose structure varies: some have one block of content, and others have many. He maintains a helper function that walks through each request to find the final piece that can be cached and tags it by hand.

The top-level `cache_control` parameter does that job. In the Message Batches API (`POST /v1/messages/batches`), setting `cache_control` directly in a request's `params`, at the same level as `model`, `messages` and `max_tokens`, automatically applies a cache_control marker to the last cacheable block in the request. He no longer has to work out which block that is.

The parameter is optional, and its type is `CacheControlEphemeral` or `null`. Since every request in a Message Batch has its own `params` object, he sets it in each request that should get the marker.